**Design note: Bundle access that stays editable under Claude Tag read-only mode**

*Context.* We manage Claude Tag through the Claude Tag API, in beta for Claude Enterprise organizations, and we keep read-only mode on so that claude.ai and Slack refuse certain manual changes. Claude Tag Bundles give Claude access in channels. A Bundle's contents include instructions, repositories, plugins, credentials and domains. The mode doesn't fully lock that access, so this note lists what can still move.

*Contents.* An organization owner or a Claude Tag admin can create a Bundle or edit what it holds in claude.ai. Some other people can make limited changes. For a channel's own Bundle, anyone who can edit the channel can change its contents too.

*Two Bundles exempt from the attachment rules.* The on-call Bundle and a channel's own Bundle can be attached, detached and deleted by people, wherever they're attached. Converting a Bundle into the on-call Bundle is refused, and so is converting it back to a normal one.

*All other Bundles.* Attaching or detaching on a channel, group direct message or workspace is refused. Deleting the Bundle while it is attached to any of those three is refused as well. Attachments anywhere else, for example on the Slack defaults (Claude Tag's **Slack** page in claude.ai), can still be added or removed.

*Channel rules.* A channel rule applies a Bundle in many channels at once, and read-only mode doesn't cover these rules. A person who sets one can give Claude a Bundle's access in a channel even though attaching that Bundle directly would be refused.

*Consequence for our design.* Each allowed change above can affect what Claude can use in a channel, so our access reviews look at Bundle contents and channel rules along with direct attachments.